"Confirm Integration Surface" is the first check in the Meeting SDK React Native 5-Minute Preflight Runbook of the Zoom plugin for Claude. It asks the developer to verify that the work is a Meeting SDK embed path for React Native, and not only a REST `join_url`. The check also notes that wrapper platforms, which it lists as Web, React Native and Electron, require extra runtime and bridge checks.